A vineyard's harvest-reporting agent must build Excel workbooks and also follow import procedures that developers keep in GitHub. The team assumes it has to choose one way of delivering instructions.

Claude Managed Agents (beta) uses both at once. Skills attached through the agent's `skills` array work alongside skills discovered in a mounted repository's root `.claude/skills` directory. In Python, with `client` and a cloud `environment` already created:

```python
agent = client.beta.agents.create(
    name="Harvest Reporter",
    model="claude-opus-5-6",
    system="You prepare harvest reports.",
    skills=[{"type": "anthropic", "skill_id": "xlsx"}],
)

session = client.beta.sessions.create(
    agent=agent.id,
    environment_id=environment.id,
    resources=[
        {
            "type": "github_repository",
            "url": "https://github.com/org/repo",
            "authorization_token": "ghp_your_github_token",
        },
    ],
)
```

`xlsx` is Anthropic's pre-built Excel skill. The repository's skills need no array entry, but they do require the `read` tool, which is on by default, and they load unreviewed, so the repository must be trusted.